**Q: What is "Dx Reporting" in the Claude marketplace?**

Dx Reporting is a plugin listed in the Claude marketplace that gives Claude a set of skills for working with DevExpress XtraReports, the DevExpress reporting library. Its listing names the platforms it targets: .NET, ASP.NET Core, Blazor, WinForms and WPF, along with Visual Studio designer code patterns. The plugin bundles several skills, most of them tied to one platform or one way of working with reports, plus a connector named Dxdocs and an agent called DevExpress Report Designer Expert. A developer adds it from its marketplace page with the "Add to Claude" button.